Three things feed the `anthropic-beta` header when the Anthropic Terraform provider (public beta) reads Claude Tag's Slack workspaces. The value `experimental-claude-tag-2026-10-21` goes out on every request, with no configuration needed. The provider-level `betas` setting contributes its own values. Anything further comes from an optional list of strings on the data source, also named `betas`, which belongs to `anthropic_beta_claude_tag_slack_workspaces` and adds to the other two.